A developer maintaining a library's book-lending system wants Claude to draft overdue reminders. The Java project is built with Maven, and the install snippet a colleague shared was a one-line Gradle entry that Maven's XML format can't use.

The Anthropic Java SDK, which gives Java applications access to the Claude API, installs through Maven as an ordinary dependency:

```xml
<dependency>
    <groupId>com.anthropic</groupId>
    <artifactId>anthropic-java</artifactId>
    <version>3.27.0</version>
</dependency>
```

Here `com.anthropic` goes in `groupId`, `anthropic-java` goes in `artifactId`, and `3.27.0` goes in `version`. These are the same three values that appear in the Gradle form, `com.anthropic:anthropic-java:3.27.0`. Once the dependency is in place, the lending system can import `com.anthropic.client.okhttp.AnthropicOkHttpClient` and build a client. Java 8 or later is required.